**A lockfile is committed and the finding remains**

Henrik, a release manager at a company with Verified status, committed a lockfile for his MCP server and still sees **Installs code in a way the directory can’t check** from the Claude plugin directory's scan.

That finding also covers files the directory can't check or read. A plugin's lockfile, including a server's, can't be checked when there is, for example, a Git source, `overrides`, `workspaces`, a second lockfile, or an `.npmrc`. The fix is to follow the directory's lockfile rules. For npm these include keeping `package-lock.json` as the only lockfile and taking every package from the public npm registry.

The other case is a text file the directory can't read. Save it as UTF-8 under 4 MiB, or remove it.

Henrik removes a second lockfile and re-saves one notes file as UTF-8. The scan refuses new plugins with these problems and updates that add one.